**Q: My assistant has a project tool, a permit tool and a billing tool, and Claude reaches for the project tool on billing questions. Am I allowed to mention other tools inside a description?**

Yes. In tool use with the Claude Messages API, saying in a tool's `description` when to use the tool and when not to helps Claude avoid calling the wrong one, and the description can name the tools to use instead.

A Claude Academy example does this for a project lookup tool called `lookup_project_status`. Its description limits the tool to questions about one specific project, then ends:

```text
This tool does not return permit or invoicing information.
Use get_permit_status or get_billing_summary for those.
```

Add similar lines to your project tool's description, using the names of your own permit and billing tools.